**`actor_ids[]`, `group_by[]=actor`, and `actor_type`**

`actor_ids[]` filters Claude's beta Usage and Cost Analytics API by the identity behind requests, such as a user or service account. It accepts the same tagged IDs that the legacy Usage and Cost API took in `account_ids[]` and `service_account_ids[]`. For grouping, `group_by[]=actor` or `group_by[]=actor_type` takes the place of `group_by[]=account_id` and `group_by[]=service_account_id`. In the response, a user's ID is at `actor.user_id` and a service account's ID is at `actor.service_account_id`.